Thirty days of data retention is required for Claude Opus 5.6 and the other Covered Models on Claude Platform on AWS, unless an organization qualifies for an exception. That requirement sits on top of a general retention policy shared with the first-party Claude API. The exception concerns an arrangement that the Anthropic account representative enables on request and that might not extend to every model, called Zero Data Retention (ZDR).